**Validation as "the new bottleneck"**

A security finding counts as a vulnerability only once validation confirms the underlying issue, and that vulnerability counts as exploitable only if it can actually be exploited in the target environment. With discovery getting faster and easier and findings arriving in enormous volume, validating them "is the new bottleneck." This view, quoted in Anthropic's October 2026 article on Claude Mythos, belongs to Noopur Davis, Comcast's EVP, Chief Information Security and Product Privacy Officer.